**"Official MCP Registry" and "MCP registry"**

"Official MCP Registry", also written "The MCP Registry", is the name of one particular Model Context Protocol (MCP) service: the one that lives at `https://registry.modelcontextprotocol.io`. "MCP registry" with a lowercase "r" means something else, namely a third-party service that provides an MCP Registry API (an API implementing the OpenAPI spec that the MCP Registry defines). The official service is currently in preview, so breaking changes or data resets may occur before general availability.